To dodge empty recaps, the developer of a fleet-maintenance assistant on Claude Sonnet 5.6 has started stripping the parts-lookup tools from requests whenever the chat gets long. That leaves mechanics without lookups at awkward moments.

The assistant relies on threshold compaction, a Messages API beta (edit type `compact_20260112`, header `compact-2026-01-12`) in which the API summarizes older context at a token trigger. When `tools` are in the request, the model, Claude Sonnet 5.6 included, occasionally calls one during summarization, and the returned `compaction` block has `content: null`.

The tools can stay. The remedy is to set the compaction `instructions` to a summarization prompt that states outright that no tools may be called, with a sentence such as "Do not call any tools while writing this summary; respond with text only."

One exception applies: a message thread doesn't accept `instructions`, so conversations run as threads cannot use this remedy.